Replaying old agent sessions for a training course, a developer at a stage-lighting rental firm finds that the earliest records say whether an action ran or waited, but not under which rule. Her replay tool prints "unknown" for all of them.

Those records can be filled in. In Claude Managed Agents (beta), tool-use events such as `agent.tool_use` have an `evaluation` object whose `type` names the permission policy that produced the outcome. Events recorded before that field was introduced omit it, but their `evaluated_permission` value is enough:

| `evaluated_permission` on an older event | Read the policy as |
| --- | --- |
| `"allow"` | `always_allow` (calls run without a check) |
| `"ask"` | `always_ask` (each call waits for approval) |

Age is not the only reason for a missing `evaluation`. It is also absent when the agent names a tool that is not enabled in the session; that event has `evaluated_permission: "deny"`, and no policy was evaluated.